The version cutoff for calling tools from a Claude-written script differs by model family. Opus support starts at Claude Opus 4.5, Sonnet support at Claude Sonnet 4.6, and Haiku support at Claude Haiku 5.5, with nothing lower listed in those families. Switching platforms does not move these cutoffs, which are the same on Microsoft Foundry (hosted on Anthropic), Claude Models on Google Cloud (Anthropic managed), Claude Platform on AWS, and the Claude API. They apply to programmatic tool calling in the Messages API.